**A type checker complains about the cost field**

Mei, a lab analyst, scripts an agent in Python to summarize experiment folders. When she compares each run's cost with a threshold, her type checker warns that the value might be missing.

The warning is correct. In the Python Claude Agent SDK, the `total_cost_usd` field on `ResultMessage`, the message that reports a `query()` call's estimated cost so far, is typed as optional. Code should check that it isn't `None` before reading it. An explicit `is not None` test works, and so does a fallback to zero with `or 0`:

```python
from claude_agent_sdk import query, ResultMessage
import asyncio


async def main():
    try:
        async for message in query(prompt="Summarize this project"):
            if isinstance(message, ResultMessage):
                cost = message.total_cost_usd or 0
                print(f"Running total: ${cost}")
    except Exception as error:
        print(f"Session ended with an error: {error}")


asyncio.run(main())
```

Mei treats the number as a client-side estimate rather than billing data.